**Worked example: which Claude Desktop changes need a restart?**

An administrator pushes four managed configuration edits, one at a time, to devices on Claude Desktop v20.24353.0 (2027-01-05). The restart rules below arrived in v20.12914.0 (2026-12-31).

1. *A new model goes first in `inferenceModels`.* That release let a changed list reach a running app without a restart, unless a setting that needs one changes too. It also made the new first model replace most users' earlier picks for new tasks and Code sessions, except in projects and Code folders with a pick of their own.
2. *A folder is added to `allowedWorkspaceFolders`.* It is writable and not selected by default, so it works without a restart. A read-only folder, or one selected by default, would need one.
3. *`artifactsSlidesEnabled` becomes `false` on the configuration server.* The value reaches running apps directly. The same holds for `artifactsDesignEnabled` and for the Enterprise Admin Console.
4. *An old folder is removed.* Removal still needs a restart. Had edits 1 and 2 been pushed with this one, they would have lost their exemption.

For the restart, `relaunchEnforcementHours` sets the deadline. Release v20.12914.0 made the restart wait, once the time is up, for as long as 6 hours for uploads, imports and commands in a Terminal tab, and up to 6 more while a Mac's keychain is locked. Sleep isn't counted. A value of `0` skips these waits.

One device has `bootstrapUrl` and also sets its own inference connection. Release v20.24353.0 made sessions on such a device wait for the server once it had named a different connection.